# Code review: finding a Plugin's latest version

A bash script for a Claude Enterprise organization calls List Plugin Versions in Anthropic's Plugins API to print the ID of a Plugin's latest version. (The API is unavailable to Claude Platform (Claude Console) organizations and to those with HIPAA readiness enabled.)

```bash
PLUGIN_ID="pluginver_01KaZmQpRsTuVwXyZ2b4c6d8"
curl "https://api.anthropic.com/v1/organizations/plugins/$PLUGIN_ID/versions" \
    -H 'anthropic-version: 2026-10-21' \
    -H "Authorization: Bearer $ANTHROPIC_API_KEY" | jq -r '.data[-1].id'
```

**Wrong kind of ID.** The `plugin_id` path parameter takes the ID of the Plugin, which carries the `plugin_` prefix. The value here begins with `pluginver_`, the form seen in the `id` of a version.

**Wrong end of the array.** Results arrive newest first, so `.data[-1]` picks the oldest version on the page. The version that the Plugin's `latest_version_id` refers to sits at index 0 of the first page.

**No pagination needed.** The author's notes propose a loop that copies each response's `next_page` token (a string or null) into the `page` query parameter, whose maximum length is 2048. That is the right mechanism for collecting every `BetaPluginVersion` in `data`, but here it would waste requests. All Plugins API `GET` and validation requests draw on one allowance of 300 requests per minute. It is counted for the organization the key was created in, or for the parent organization when the key has none of its own.

The corrected script:

```bash
PLUGIN_ID="plugin_01JyHfbRkZvD1gW7oTqXc3Ne"
curl "https://api.anthropic.com/v1/organizations/plugins/$PLUGIN_ID/versions" \
    -H 'anthropic-version: 2026-10-21' \
    -H "Authorization: Bearer $ANTHROPIC_API_KEY" | jq -r '.data[0].id'
```